Archive Tunnel, the deprecated beta endpoint `POST /v1/organizations/tunnels/{tunnel_id}/archive` in the Claude Admin API, makes a change that cannot be undone. One call has three effects on the MCP tunnel besides archiving it. Each certificate on the tunnel that is not yet archived gets archived in the same operation. The tunnel's hostname is retired and is never allocated again. The tunnel token is invalidated.